**`max_characters` works on any version of Claude's text editor tool, right? It's just an optional field.**

Optional, yes; available on every version, no. `max_characters` is the parameter in the text editor tool's definition that controls truncation when Claude views large files, and it is compatible only with `text_editor_20250728` and later versions. Anything earlier is not compatible with it. Check the `type` field of your tool entry in the Messages API request, since that string is where the version is set. A compatible definition looks like this:

```json
{
  "type": "text_editor_20250728",
  "name": "str_replace_based_edit_tool",
  "max_characters": 10000
}
```

Your own code then cuts the file contents to that length when it runs a `view` command.